**I teach a couple of classes and assumed StudyFetch was purely for students. Is there anything in it for me?**

There is. According to Anthropic's case study on StudyFetch, teachers on the Claude-powered platform can do three things: track student progress, assign targeted study materials, and receive AI-powered analytics on how the class is performing. Esan Durrani, the company's CEO and co-founder, said uptake among educators surprised the team: "Teachers have embraced StudyFetch beyond our expectations." He also reported that teachers wanted the features extended, saying, "They're asking for more ways to integrate AI-powered feedback and analytics into their teaching."